Sonnet at medium effort with an explicit cache breakpoint was the Pareto-optimal configuration, meaning the cheapest one still meeting the quality bar, in the Claude Cookbook guide "Cost Optimization on the Claude API" (August 2026). The bar was a 100% pass rate on the guide's claim-adjudication eval, and this setup cost 13x less than the unoptimized Opus High baseline. Before any production decision, the guide advises around fifty eval cases and at least five trials per configuration.